# Review notes: two refactoring requests for Claude Code

A team lead looked over two requests that a colleague planned to send to Claude Code cloud sessions, which run on cloud infrastructure against a GitHub repository without active supervision.

## Request 1: approved for the cloud

```
The UserService class in /src/services/user.go is 800 lines long.
Split it into three focused services:
  - UserAuthService (login/logout/sessions)
  - UserProfileService (profile CRUD operations)
  - UserPreferencesService (settings/preferences)

Ensure all tests still pass.
```

**Comment:** This is refactoring with a clear scope, the same category as extracting code or organizing module structure. The three target services and their responsibilities are named, so Claude is unlikely to need guidance mid-task. The final line points to the test suite, which lets Claude verify that the split didn't break existing functionality. The work will take time, but it needs no input once the structure is defined. Start it and review the organized result afterward.

## Request 2: move to a local session

```
The services folder feels tangled. Look at a few ways to reorganize it.
```

**Comment:** No boundaries are defined here, and we don't yet know which approach we want. Investigating different approaches is exploratory work, and it fits a local Claude Code session in Claude Desktop, the terminal, or an IDE. The back-and-forth there lets you refine the request as you learn and brings out requirements that weren't obvious at the start.

You will probably also want to redirect Claude after seeing its first ideas. Tasks that need frequent course correction belong in a local session because the feedback is immediate: you adjust direction while Claude is working, instead of waiting for a complete result.